A consultancy's Slack workspace has more people in it than its Claude organization does. The Owner who brought Claude into Slack wants to decide whether everybody in the workspace can use it or only a narrower group.

Claude Tag, in beta on the Team and Enterprise plans, handles this with the Member Access setting, found in **Organization settings > Claude Tag**. It has three modes. The first opens Claude Tag to anyone in the Slack workspace. The second opens it to any member of the Claude organization, which suits this consultancy if it wants to stick to those members. The third admits only members whose role allows it; this is role-based access and is available on the Claude Enterprise plan. Whichever mode is chosen governs both channel mentions and direct messages.